# `generateSignature` in the Zoom plugin's manual RTMS example

`generateSignature` is the function that produces the Zoom RTMS handshake signature in the Zoom plugin's manual WebSocket example (anthropics/knowledge-work-plugins). It joins the client ID, an ID value and the stream ID with commas, computes HMAC-SHA256 keyed with the client secret, and returns a hex digest. The ID value is `meeting_uuid` for meetings and webinars and `session_id` for Video SDK. Both the signaling handshake and the media handshake call this same function.

```javascript
function generateSignature(clientId, idValue, streamId, clientSecret) {
  const message = `${clientId},${idValue},${streamId}`;
  return crypto.createHmac('sha256', clientSecret)
    .update(message)
    .digest('hex');
}
```